`BetaEligibilityList` is the object that fills the `data` array returned by `GET /v1/user_profiles/eligibility_lists`, the Claude API's beta List Eligibility Lists endpoint for Anthropic-approved platforms. Each object describes one version: `type` is always `"eligibility_list"`, `id` is unique to the version and begins with `elst_`, `created_at` is the RFC 3339 time Anthropic published it, `file` gives the file's length and hash, and `policy` is the policy attestation key naming the list.

```json
{
  "id": "elst_011CZkZEw1jJdr7oATSiWoB2",
  "created_at": "2026-11-20T17:00:00Z",
  "file": {
    "sha256": "9f86d081884c7d659a2feaa0c55ad015a3bf4f1b2b0b822cd15d6c15b0f00a08",
    "size_bytes": 5641440
  },
  "policy": "efs_edc_20261119",
  "type": "eligibility_list"
}
```